Claude Code subagents, which work with context isolated from the main conversation, work best for multistep workflows where each phase requires a different perspective, according to Anthropic's CLAUDE.md guide of November 25, 2025. Implementation needs architectural context and feature requirements, while security review needs fresh eyes focused solely on vulnerabilities. The guide's example is telling Claude, after implementing a payment processor, to "use a sub-agent to perform a security review of that code" rather than continuing in the same conversation.